A general counsel wants to tell apart clauses that are legally dangerous from clauses that mainly get in the way of deals, since one severity score would blur the two. The nda-review skill in Anthropic's commercial-legal plugin (claude-for-legal repository) rates every flagged item in a YELLOW triage (lawyer's eyes needed) and every critical issue in a RED triage (stop, talk to legal first) on two separate four-level scales:

```markdown
**Legal risk:** [🔴/🟠/🟡/🟢] | **Business friction:** [🔴 Blocks deals / 🟠 Slows deals / 🟡 Confuses customers / 🟢 Invisible]
```

Legal risk uses the four colored markers alone. Business friction attaches a label to each one: 🔴 Blocks deals, 🟠 Slows deals, 🟡 Confuses customers and 🟢 Invisible. Both ratings appear side by side on each item she reads.